**Worked example: a claims status idea becomes an intent.md**

Anthropic's AI-native SDLC playbook, by Louis Claxton (August 21, 2026), illustrates its Stage 1 play, "Capture as intent.md," with a sample file from claims operations. An `intent.md` is a version-controlled markdown proto-spec stating what is wanted, why and under which constraints, captured once in the originator's words and ready for the next stage to use.

Following the play's five steps, the originator would describe the problem to Claude informally and brainstorm while Claude asks an analyst's questions on scope, users, constraints and success. The originator would then ask Claude to write the file from the organization's template, fix any misunderstanding, and commit it to the shared home for the product owner to pick up.

```markdown
# Intent: claims status self-service
Author: J. Ortiz (claims operations). Status: draft.

## Problem
Customers phone the contact center to ask where their claim is.
Handlers spend roughly a third of call time on status-only queries.

## Proposed outcome
Customers see claim status, next step and expected date in the portal.

## Affected users and systems
Claims handlers, portal team, claims-core API.

## Constraints
No new PII in the portal session. Existing authentication only.

## Open questions
Do third-party loss adjusters need access too?
```

Its five headings match what the playbook says a template can cover: problem, proposed outcome, affected users and systems, constraints, and open questions. A technical team member can encode that template as a skill, with a lead signing it off.

Once the intent is accepted, Claude drafts `spec.md`, the requirements and design spec. The product owner checks that the spec solves the stated problem and that the question about loss adjusters is either answered or carried forward. Each concern Claude flagged is resolved with its policy owner before engineering sees the spec. Committing `spec.md` alongside `intent.md` leaves a pair of files recording what was asked for and what was decided.